`GetVideoCanvas()` and `GetVideoPipe()` are the two methods on an `IZoomVideoSDKUser` that open the two distinct video rendering paths of the Zoom Video SDK for Windows. The first leads to the Canvas API, which is SDK-rendered. The second leads to the Raw Data Pipe, which is self-rendered, meaning that the application draws the frames. The partner-built Zoom plugin's singleton hierarchy guide labels them Path A and Path B.

```cpp
user->GetVideoCanvas()  // Path A: Canvas API
user->GetVideoPipe()    // Path B: Raw Data Pipe
```